**Troubleshooting: "Is our Claude Enterprise MCP tunnel still on a supported release?"**

**Symptom.** Your organization runs an MCP tunnel in Claude Enterprise, and nobody can say which release is deployed or whether Anthropic supports it.

**Background.** The tunnel stack is the software you deploy for the tunnel. Its releases go by the version number of the Helm chart, and every release carries its own versions and digests for three components: the chart, the proxy image and the tunnel client image. A digest is the `sha256:` value that identifies one of those components.

**Check 1: rule out a research preview tunnel.** Open the tunnel's page in claude.ai. Any one of these signs marks a research preview tunnel:

- The page shows a **Beta** badge.
- The page shows **Beta token**.
- The page has no **Connect tokens** section.

If one applies, read the "Upgrading from research preview" guidance before anything else.

**Check 2: find the release.** For an install made with `helm`, this command shows the chart version, which is the release name:

```bash
helm list -n mcp-tunnel
```

For a Docker Compose deployment, open the `.env` file in the deployment directory. Compare the image digests there with the digests published for each release.

**Check 3: compare with the support minimum.** Helm chart 3.0.0 and later are supported, and so are the images that belong to those releases. The minimum can rise, but Anthropic gives notice before raising it.

**Fix.** To move the install to a later release, follow the "Upgrade to a new release" procedure.